Trend analysis, as Anthropic's "The Founder's Playbook: Building an AI-Native Startup" presents it, uses Claude to listen for early indicators of whether a startup is entering at the right moment. Founders track subreddits and LinkedIn groups for the exact language users apply to the problem, and they ask Claude for analogous markets where a similar problem was solved. The exercise asks Claude to identify three external trends (regulatory, technological, or demographic) that could significantly affect the market in the next two years and to assess each as a tailwind or headwind for the hypothesis.